**`sshHostAllowlist` and jump hosts**

`sshHostAllowlist` is the managed setting whose hostname patterns limit where a Claude Desktop SSH session can connect. With Claude Desktop v3.1623.0 or later, the check also covers the session's jump hosts, the intermediate machines a connection passes through on its way to the destination. Those jump hosts have to match a pattern in the list too, so listing only the final host isn't sufficient on these versions.